A team with a working set of Claude Sonnet 5 prompts can expect them to perform well, unedited, after switching to Claude Sonnet 5.5, and can keep building on the patterns it learned for the earlier model. If the job is among the hardest long-horizon tasks, the team should pick an Opus model over Claude Sonnet 5.5.